Taking a person-attached Claude Tag Bundle off is allowed while putting a Bundle on returns `400`. That asymmetry applies to one kind of Slack conversation in the Claude Tag API, which is in beta for Claude Enterprise organizations only. The same conversation rejects settings sent in an update with `400`, and an attempt to remove it from Claude Tag fails with a `400` lacking an `error_code`. It's a group direct message, and removal jobs should skip it.